**Test setup** keeps failing for a sports league that is connecting its own Amazon S3 bucket to a match commentary product built on Claude. The league's engineer says he followed the deployment instructions in the header of a Terraform file copied from Anthropic's documentation.

The copy is the cause. For Enterprise Frontier Safeguards (EFS), the documentation's CloudFormation template and Terraform file show `o-xxxxxxxxxx` where Anthropic's AWS organization ID belongs, and a setup made from either one fails **Test setup**. Both headers do explain how to deploy, yet these copies exist for review only. They must not be deployed, and copying a trust policy out of them is also ruled out.

The commentary product's developer directs the league to the file from the Create in AWS step of the **Connect storage** dialog box, the only file a customer runs.